**Lovable connector (Claude marketplace)**

Lovable is a connector listed in the Claude marketplace on claude.com, where its entry carries an "Add to Claude" option. The connector is the Lovable MCP Server, and its listing says that it lets users create, iterate on, inspect, and deploy Lovable projects. The tagline under the name reads "Build, iterate, inspect, and deploy Lovable apps". The listing also names the 24 tools that the server provides.